`with_raw_response` in Anthropic's Python SDK gives access to the HTTP headers of a Claude API response. Calling the Messages API through it lets you read `anthropic-workspace-id`, the ID of the workspace the key resolved to. Set `ANTHROPIC_API_KEY` to a key scoped to a single workspace. An Admin API key is the wrong credential for this pattern.

```python
client = anthropic.Anthropic()

response = client.messages.with_raw_response.create(
    model="claude-opus-5-6",
    max_tokens=1024,
    messages=[{"role": "user", "content": "Hello, Claude"}],
)
workspace_id = response.headers.get("anthropic-workspace-id")
print(f"Workspace ID: {workspace_id}")
```